`custom_ca_certificate_updated`, `github_app_client_secret_updated`, `github_app_private_key_updated`, `webhook_secret_updated` and `read_replica_hostnames_updated` are optional, nullable booleans on the Compliance API's `ghe_configuration_updated` activity. In order, they say whether an admin's update to a GitHub Enterprise (GHE) configuration replaced the custom CA certificate, the GitHub App client secret, the GitHub App private key, the webhook secret or the read replica hostnames. The activity is listed by `GET /v1/compliance/activities`.